**Making something run every time, not only when Claude decides to**

*Q: I want my formatter to run after each file edit in Claude Code. Asking nicely in the prompt leaves it up to the model. Is there anything guaranteed?*

A: Use a hook. A hook is a handler you define that Claude Code executes automatically at a particular point in its lifecycle, for instance before a tool runs, after a file edit, or when a session starts. Hooks are deterministic, meaning they fire at those fixed points and the model has no discretion over whether they run.

The handler can be any of five kinds: a shell command, an HTTP endpoint, an MCP tool, an LLM prompt, or a subagent. For a formatter, a shell command that fires after a file edit is the natural match.